Turning on every switch "just in case" was how a freelancer configured his agent for checking used-car listings. Later he noticed that each request cost more input tokens than a colleague's similar agent, even on identical pages.

The difference lies in which members of the browser use tool are active. The `browser_toolset_20260801` entry supplies 27 member tools by default, at about 6,600 input tokens per request (about 6,670 on Claude Sonnet 5, about 6,610 on the other supported models). Four more members are optional, and enabling all four adds about 880 tokens on top. The adjustment also works downward: disabling members through `configs` on the toolset entry lowers the count. Each `configs` key is a member name, and its value accepts `enabled` or `defer_loading`. He must leave at least one member enabled, or the API returns an `invalid_request_error`.